# Decision Guide: Does Skill Creator Fit the Task?

The questions below match a task involving a skill against the uses stated for Skill Creator, a Claude marketplace plugin for making, improving and measuring skills. Its listing is at claude.com/marketplace/plugins/skill-creator.

**Does the skill not exist yet?**
Creating a skill from scratch is the first use that the Skill Creator listing gives.

**Does the skill exist but need changes?**
Skill Creator also covers skills that have already been written. The listing says to use the plugin when a user wants to "update or optimize an existing skill."

**Does the skill need testing?**
Running evals is a third stated use. Evals, short for evaluations, serve here to test a skill.

**Does the skill's performance need a benchmark?**
The fourth stated use is to "benchmark skill performance with variance analysis." Variance analysis examines how widely results differ from one another.

A yes to any one of these four questions means the task falls within the plugin's described purpose.

## Which component does the work

Choosing among components is unnecessary, because the Skill Creator plugin includes just one skill, `skill-creator`. According to the listing, that single skill handles the creation of new skills, the modification and improvement of existing ones, and the measurement of skill performance.

| Task | Function of `skill-creator` |
|---|---|
| Start a skill from scratch | Create new skills |
| Update or optimize a skill | Modify and improve existing skills |
| Run evals on a skill | Measure skill performance |
| Benchmark with variance analysis | Measure skill performance |